**Q: Order of events in a streamed Claude Messages API response?**

A stream opens with `message_start` and closes with `message_stop`. The Claude Cookbook's "Retrieval augmented generation" guide, published July 2, 2024, recorded this sequence in its evaluation log:

1. One `message_start` event comes first.
2. The content blocks follow, and each block has its own start, delta and stop events.
3. `message_delta` events arrive after the content blocks.
4. A `message_stop` event ends the stream.

There is one exception to the fixed order: `ping` events may be dispersed throughout the stream. A handler that checks the sequence should therefore accept a `ping` between any of the events above instead of treating it as out of order.